**Programmatic tool calling: the rule for the answering user message**

Programmatic tool calling on the Claude API is enabled when a custom tool lists allowed callers (the `AllowedCallers` field of `anthropic.ToolParam` in the Go SDK) and the code execution tool `CodeExecutionTool20260120Param` is declared beside it. It restricts the request that answers a pending tool call: that request's user message must be made up of `tool_result` blocks, the blocks that return a tool's output, and no other block type. The same request must pass the container id as well.